**What checks belong in a custom tool handler once async tools are on?**

With Claude Managed Agents async tools, the server can close a call before you answer, and your code keeps running regardless. Check twice. Before starting, skip a call that already has a result or whose thread has terminated (track `session.thread_status_terminated`). Then look for a result again before each irreversible step. In Python:

```python
closed: set[str] = set()

def note_result(event) -> None:
    if event.type == "user.custom_tool_result":
        closed.add(event.custom_tool_use_id)
```

Test `call.id in closed` at both points. The first check matters for subagents especially. When the server closes a subagent's call, a copy of the error result usually reaches the primary thread's stream, and it sometimes arrives before the call's own event does.